`AssistantMessage` is the Python Agent SDK dataclass for an assistant response. It requires `content`, a list of content blocks, and `model`, the model that generated the response. Seven optional fields default to `None`. Among them, `usage` holds per-step token usage with the same keys as `ResultMessage.usage`.

```python
@dataclass
class AssistantMessage:
    content: list[ContentBlock]
    model: str
    parent_tool_use_id: str | None = None
    error: AssistantMessageError | None = None
    usage: dict[str, Any] | None = None
    message_id: str | None = None
    stop_reason: str | None = None
    session_id: str | None = None
    uuid: str | None = None
```